The US, JP, AU, and EU endpoint types for the Messages API in Claude in Amazon Bedrock correspond to inference profiles, which route within a geography. US is offered in `ca-central-1`, `us-east-1`, `us-east-2`, `us-west-1`, and `us-west-2`. JP covers `ap-northeast-1` and `ap-northeast-3`, and AU covers `ap-southeast-2` and `ap-southeast-4`. EU is offered in `eu-central-1`, `eu-central-2`, `eu-north-1`, `eu-south-1`, `eu-south-2`, `eu-west-1`, `eu-west-2`, and `eu-west-3`. Every one of these regions offers the global endpoint as well.